**Q: For Macs, is the DMG the only way to install Claude Desktop? Most of our staff have standard accounts, not admin ones.**

There are two macOS installers. The `.dmg` comes from claude.com/download, and the user drags **Claude.app** to Applications. The `.pkg`, called Claude PKG, is the one to deploy with your MDM to Macs with standard user accounts, so it matches your situation. Download it here:

```
https://claude.ai/api/desktop/darwin/universal/pkg/latest/redirect
```

For Claude Desktop on third-party (3P), the standard app plus a managed configuration that activates third-party inference mode, running tasks with all their tools requires macOS 14 (Sonoma) or later on Apple silicon or Intel (x64). If the configuration also comes by MDM profile, deploy it before the app.